Subscribing an endpoint to `vault_credential.refresh_failed` tells you when an `mcp_oauth` credential in a Claude Managed Agents vault cannot be refreshed. The webhook, part of a beta feature on the Claude API and Claude Platform on AWS, has two triggers: the refresh token is invalid, or the OAuth server returned an irrecoverable error. The delivery carries the event `type` and `id`, and the object is fetched separately with `GET`.